Tomás is planning a Go upgrade for a chess-coaching app. His wish list has a newer Opus model with its new thinking option, quicker replies from that model, and a non-beta setting for how thinking is shown. He needs the lowest version of the client library that covers all of it.

Three releases of the Anthropic Go SDK (anthropic-sdk-go) are involved:

- Version 1.21.0 (2026-02-05) released Claude Opus 4.6 and adaptive thinking.
- Version 1.22.0 (2026-02-07) enabled fast mode in `claude-opus-4-6`.
- Version 1.27.0 (2026-03-16) made the thinking display setting generally available.

Version 1.27.0 is therefore the earliest that includes all three. If the app only needed Claude Opus 4.6 with adaptive thinking, 1.21.0 would be enough, and 1.22.0 would add fast mode, which that release enabled specifically for `claude-opus-4-6`.